The `save_note` function in the Claude Cookbook recipe "Note-saving tool with Pydantic and Anthropic tool use" (April 12, 2024) is the Python code behind a client-side tool, one that executes in the developer's own program after Claude requests it. The sample is a dummy: it prints a success line and stores nothing. A developer who wants notes saved somewhere has to implement the function.

```python
def save_note(note: str, author: dict, priority: int = 3, is_public: bool = False) -> None:
    print("Note saved successfully!")
```